An archivist at a newspaper has thousands of articles to convert into vectors and hopes to send them all in one request. How many can go at once?

The Claude Cookbooks embeddings guide sets out two limits, stated as current, on a list of texts sent to Voyage AI for embedding. The maximum length of the list is 128. The total number of tokens in the list is at most 320K for `voyage-2` and 120K for `voyage-code-2`. The same limits are given for the `texts` argument of the Python `embed()` method and for the `input` field of Voyage's HTTP API.

Both limits apply to each list, so the archivist has to split the collection across requests. With `voyage-2`, every batch holds no more than 128 articles and no more than 320K tokens in total; with `voyage-code-2`, the token ceiling is 120K.